`status.reason.type` says why a Safety Case closed in Anthropic's Safety Cases API, a beta part of the Compliance API. It applies to cases whose `status.type` is `closed`. The value `responded` means that Anthropic has your response. `window_ended` means that no valid response reached Anthropic within 7 calendar days of the case's `created_at`. `ended_by_anthropic` means that Anthropic ended the Safety Case before that point. Anthropic can add close reasons, so code should accept other values too.

```json
{ "status": { "type": "closed", "reason": { "type": "responded" } } }
```